Retrieving a specific whiteboard over Zoom Whiteboard MCP ends with a call to `get_a_whiteboard`, which takes a `whiteboard_id`. That identifier is confirmed beforehand by calling `list_whiteboards`, the tool that shows which whiteboards are accessible. Both calls rest on a starting requirement, namely a user OAuth token carrying the Whiteboard read scopes. The Zoom plugin in anthropics/knowledge-work-plugins sets out this three-step order of token, list and get as the read workflow of its `zoom-mcp/whiteboard` skill.